**Q: Which protein and gene databases can Claude reach with ToolUniverse?**

The ToolUniverse integration, a desktop extension in the Claude Desktop App, includes these biological databases. UniProt supplies protein knowledge, and RCSB PDB supplies protein structures. Ensembl holds genomic data and annotations. The NCBI databases on offer are GenBank, RefSeq, and the SNP database. Gene Ontology provides annotations for biological process, function, and location. ChEMBL covers bioactive molecules and drug discovery. All of them are third-party resources, and ToolUniverse bears no responsibility for their accuracy, completeness, or continued availability.